**Cloud sessions under the Claude Enterprise HIPAA configuration**

Claude Code cloud sessions, including those started from Claude Code on the web or Claude Desktop, are not available while a Claude Enterprise organization has the HIPAA configuration applied. That configuration is the setting that brings local Claude Code and Cowork sessions under Anthropic's Business Associate Agreement (BAA). The same holds for Claude Code in the Claude mobile app, for Cowork in the cloud (started on the web or in the mobile app), and for self-hosted environments, which run cloud sessions on your own infrastructure. No setting turns these features on.